**NotebookEdit permission rules**

NotebookEdit, Claude Code's tool for modifying Jupyter notebook cells, is governed by permission rules written in the `Edit(...)` path format. Permission rules are the entries in settings that control which tools Claude can use and when it asks first. This rule covers NotebookEdit calls on files in the `notebooks` directory:

```
Edit(notebooks/**)
```